Finding a contract by searching and filtering a whole repository, checking its details, metadata and version history, or looking up a counterparty or a template are all tasks Claude can perform with the right connection. The Claude marketplace listing that describes these lookups belongs to the SpotDraft plugin, and they work when SpotDraft is connected to Claude.